**Limits of a pause on a self-hosted server**

A pause on a self-hosted Claude Managed Agents server can fail to stop a sandbox. Compromised code is able to freeze the sandbox's worker and carry on with the network access that the sandbox has. Two conditions call for stopping the sandbox by hand: you suspect a compromise, or the session remains in `pausing` after a minute. The job takes an administrator's credential and a terminal, prepared the same way as for pausing an agent.